Beat detection, finding stock B-roll (supporting shots), building a document and creating a recipe are four actions named among the tools of one Claude marketplace plugin. The corresponding identifiers are `detect_beats`, `find_stock_broll`, `build_document` and `create_recipe`. They belong to Eddie AI, the plugin whose listing says it turns hours of interview footage into a cut for finishing in Premiere Pro, DaVinci Resolve or Final Cut Pro.